Two plugins at a wedding photography franchise each shipped with a skill file that the server couldn't read. One got a definite classification and the other came back blank, and the developer wants to know which outcomes to code for.

The field is `reach` in the Plugins API, available to Claude Enterprise organizations. When a skill's `SKILL.md` or a command file could not be read, the result depends on what else the version declares. With an MCP server or a CLI, it is `remote` despite the unreadable file. Without that, it is either `null` or `privileged`. Under today's rules such a version is never `contained`, the value for versions that are neither `remote` nor `privileged`. Her code needs branches for three outcomes, with `null` treated as unclassified.